Launch is two days away for Sofia, a QA tester at a conference organizer. The new service accepts notifications from Zoom and rejects any request that fails an authenticity check. She asks what deserves a test before real events start flowing.

The Zoom plugin in Anthropic's knowledge-work-plugins repository advises, in its webhooks subscriptions reference, testing the endpoint to validate signature handling before going live. A webhook is a real-time event notification from Zoom, and its signature arrives in the `x-zm-signature` header. The plugin's example checks it like this:

```javascript
function verifyWebhookSignature(req, secret) {
  const message = `v0:${req.headers['x-zm-request-timestamp']}:${JSON.stringify(req.body)}`;
  const hashForVerify = crypto
    .createHmac('sha256', secret)
    .update(message)
    .digest('hex');
  
  const signature = `v0=${hashForVerify}`;
  return signature === req.headers['x-zm-signature'];
}
```

In the example handler, a failed check returns status 401 with `Unauthorized`. Sofia can confirm that correctly signed requests pass and that mismatched ones receive that rejection.